**Q: I've connected Gmail and Google Drive to Claude and I often have it read things for me. Do my emails and files end up in the monthly recap?**

The raw content doesn't. When Claude pulls an email or file from a connected service such as Gmail or Google Drive into a chat, the monthly recap (Claude's overview of how you have been using it) doesn't incorporate that email or file itself. It may, however, incorporate anything Claude wrote in the chat about it. If you ask Claude in a chat to summarize your inbox, for example, the emails aren't pulled into your recap, but the summary Claude wrote is. The recap is available on Free, Pro, Max, and Ultra plans when memory is turned on.